**Ultrareview posting outcomes**

Ultrareview, Claude Code's research preview cloud review (`/code-review ultra`), ends a post to a `github.com` pull request with one of three reports from Claude:

- **Posted**: Claude shares a link to the new comment.
- **Already posted**: the same review was posted to the PR earlier, so Claude points you to the pull request and doesn't add a second comment.
- **Failed**: Claude explains the reason, and the findings remain in your terminal for you to post by hand.

Posting findings requires Claude Code v2.1.227 or later.